**Does Claude see only the one line shown on screen?**

When another Claude Code session sends a multi-line message, you see a single dim line such as `› Message from @api-worker: Schema migration finished (ctrl+o to expand)`. Claude gets the entire text regardless, and expanding the line has no effect on that. What's displayed is who sent the message plus its opening line, ending in `…` if that line runs long. This line stays in the conversation and is the preview for an incoming cross-session message.